Rosa maintains a small nonprofit's website and drafts her requests to Claude in a separate text editor before pasting them into the terminal. She started doing that out of fear that her screen reader would repeat the whole line with every keystroke or lose track of what she was writing.

Claude Code's screen reader mode lets her type directly at the prompt. Claude Code keeps the terminal cursor on the input caret, the point where text is inserted, so her screen reader's read-current-line command reads the prompt she is editing. When she types at the end of the input line, or presses `Backspace` there, Claude Code writes only the characters that change, and her screen reader echoes only those characters.

The mode is opt-in. To have it in every session, Rosa puts this in her user settings file:

```json
{
  "axScreenReader": true
}
```